A browser extension condenses long forum threads into a paragraph. Now and then users see no summary, yet the developer's `try`/`except` block around the Claude call never fires, and the request log shows status 200.

The likely explanation is in the `stop_reason` field, which every successful Claude Messages API response carries to say why generation ended. When Claude declines, safety classifiers return the value `refusal` inside a normal HTTP 200 response. Nothing failed in processing, so there is no error to catch, and the extension has to test the field itself. In Python:

```python
client = anthropic.Anthropic()
response = client.messages.create(
    model="claude-opus-5-6",
    max_tokens=1024,
    messages=[{"role": "user", "content": thread_text}],
)

if response.stop_reason == "refusal":
    print("Claude was unable to process this request")
```

Inside that branch, the extension can show a notice and consider rephrasing or modifying the request.